**Where does a `btgt_` ID come from in the Claude Tag API, and will it be enough by itself to undo an attachment?**

It's the ID of a Bundle target, the object returned when you attach a Bundle (a named set of access for Claude) to a Slack channel or workspace. For a channel, the target has `type`, `slack_channel_id`, and `created_at` alongside `id`:

```json
{
  "type": "slack_channel",
  "id": "btgt_011CZkZpBv9yQd6wKhAr8MnU1CZkZwPd5fSj8tMxUr3ZcH",
  "slack_channel_id": "slch_011CZkZmRt4vNq8sHbYw2KdX",
  "created_at": "2026-10-19T16:21:44Z"
}
```

On its own it isn't enough. Detaching takes two IDs: the target's `btgt_` ID and the Bundle's `capp_` ID, so keep them together. The Claude Tag API is in beta and available to Claude Enterprise organizations only.